The `anthropic-beta` header must be present, with the value `mcp-tunnels-2026-06-22`, whenever your own code uses a setup token to call Anthropic's tunnel certificate API for a Claude Enterprise MCP tunnel:

```
anthropic-beta: mcp-tunnels-2026-06-22
```

That API is in beta. A setup token is the credential that an Owner creates in claude.ai for adding, viewing, and revoking one tunnel's certificate authorities (CAs). The tunnel stack's setup component relies on the same API when it adds its CA.